# Decision guide: a restrictive covenant appears in an offer

Step 3 of the hiring-review skill, part of the employment-legal plugin in Anthropic's claude-for-legal repository, gives Claude an order of decisions for restrictive covenants in an offer letter.

**Does house policy give this hire a covenant?** The company's restrictive covenant policy is applied first, since some companies use covenants selectively. The jurisdiction's rules are researched afterward as overlays.

**Which kind of covenant is it?** Non-compete, customer non-solicit, employee non-solicit, confidentiality/trade-secret and IP assignment clauses each have their own rules.

**Can remembered law be used?** No. The skill tells Claude not to rely on prior memory of which states permit non-competes, noting that legislation, agency action and litigation have shifted enforceability in multiple states in recent years.

**What should the research record?**
- Any salary or income threshold on which enforceability depends
- Notice, consideration or garden-leave requirements
- Carve-outs for particular industries, such as healthcare or broadcasting
- Reasonableness tests for duration and geographic scope
- Whether choice-of-law and choice-of-forum terms are enforceable for out-of-state covenants

**What if the research tool finds little?** A rule called "No silent supplement" applies when the configured legal research tool returns few or no results. Claude is to report what was found and stop, without filling the gap from web search or model knowledge unless it asks first. It then offers four options:
1. Broaden the search query.
2. Try a different research tool.
3. Search the web, with results tagged `[web search — verify]` that should be checked against a primary source before anyone relies on them.
4. Flag the item as unverified and stop.

Whether to accept lower-confidence sources is a lawyer's decision.